Collecting a reader's decision in an html-plan page is done with form controls chosen by the kind of answer wanted. A single choice uses radios, and several choices use checkboxes with a common `name`. Free text uses a named textarea or text input, a scale uses a range input, and an ordering uses a list the reader drags. Short options can sit in a row inside `<div class="opts-row">`. The controls go in a `doc-ask` block, which html-plan defines in Anthropic's claude-plugins-community repository.

```html
<textarea name>
<input type=text name>
<input type=range name min max value>
<ol class="rank" data-name="x"><li data-value="a">
```